Telling an advisor consultation apart from subagent traffic in Claude Managed Agents (beta) cannot rely on tool calls or outgoing messages, because consulting the advisor model produces neither `agent.tool_use` nor `agent.thread_message_sent`. A client matches on a name. For the advice itself, it checks `from_agent_name` on the `agent.thread_message_received` event delivered to the primary thread. For thread lifecycle events, it checks `agent_name`. The value to match in both fields is `anthropic.advisor`.